**`BetaClaudeTagBundleTargetCreate`**

`BetaClaudeTagBundleTargetCreate` is a union type in the Claude Tag Bundle Targets API, part of the Claude platform's beta organization API. A Bundle Target represents a Bundle's attachment to a Slack channel or Slack workspace, and the union has one member named for each:

```
BetaClaudeTagBundleTargetCreate = BetaClaudeTagSlackChannelBundleTargetCreate or BetaClaudeTagSlackWorkspaceBundleTargetCreate
```

A value of this type is either the Slack channel variant or the Slack workspace variant.